An environment inside a self-hosted Claude Managed Agents deployment does not wall off one trust level from another. The server API key reaches every environment. Any caller with a role can also run sessions in every environment, and those sessions get whatever network and files that environment's workers (the programs that run the agent's tools) can reach. Each deployment therefore serves one tenant at one trust level.